Can pens and notebooks from one vendor go on a single purchase order? A stationery shop's developer assumes that answering this as a follow-up means fetching the vendor's terms a second time.

Anthropic's Python inventory agent, written for `claude-opus-5-6` with adaptive thinking on the Claude API, illustrates otherwise with made-up records. The first turn fetches product MUG-7 and supplier SUP-2 through a `get_record` tool. The second question, sent on the same `messages` list, is "How about MUG-9? Can both share one order?" Claude makes one call, for MUG-9, and learns that 300 units at 30 a week is 10 weeks of stock. It pairs that with the SUP-2 record from the previous turn, which has a 200-unit minimum, and concludes that both products can share an order. The stationery agent gets the same opportunity by keeping vendor results in its history.